**Every marina on the coast, one row each**

For a sailing app, an agent must search the web and fill a long table of marinas with their berths and facilities. Missing rows hurt as much as wrong cells. The developer wonders which of Anthropic's measurements resembles this job.

WideSearch is the close match. It comes from Wong et al., "WideSearch: Benchmarking Agentic Broad Info-Seeking," arXiv:2508.07999, 2025. Its tasks are broad web research, and grading looks at how complete and how accurate a many-row table is. For its Claude Platform cost-optimization guide, Anthropic ran 200 problems, with 3 runs per configuration, on August 1 to 2, 2026.

One finding from that benchmark and three others: Claude Fable 5 at `medium` effort matched the default's accuracy at about 70% to 87% of the cost. Models might have seen public tasks in training, so the developer should verify the result on marina lists.